**Checklist: an afternoon prototype of ticket routing on the Claude API (Python)**

1. **Get a draft.** Run the metaprompt recipe from the Claude Cookbook and let Claude write the first version of your classification prompt.

2. **Confirm the essentials.** Whether drafted by Claude or by hand, the prompt must contain the support request's text and ask for two things: a single-sentence summary of the request, and its intent, the category label that describes what the customer wants.

3. **Define Claude's role.** Anthropic's example casts Claude as a customer support ticket classification system and directs it to analyze the ticket carefully for the customer's core intent and needs.

4. **Wrap the prompt in a function.** The example uses `classify_support_request(ticket_contents)`, where an f-string inserts the ticket between `<request>` tags. TypeScript, C#, Go and Java versions name the variable `ticketContents`, and PHP names it `$ticketContents`.

5. **Pick the model.** Claude Haiku 5.5 (`claude-haiku-5-5`) fits routing because no current model is faster or more cost-effective, and `low` effort is enough for simple, high-volume work such as classification.

The skeleton below omits the label list and the examples:

```python
import anthropic

client = anthropic.Anthropic()

def classify_support_request(ticket_contents):
    classification_prompt = f"""You will be acting as a customer support ticket classification system.

    <request>{ticket_contents}</request>

    Please carefully analyze the above request to determine the customer's core intent and needs.
    The summary should be enclosed in <summary> tags and the intent in <intent> tags.
    Return only the summary and the intent.
    """
    return client.messages.create(
        model="claude-haiku-5-5",
        max_tokens=2048,
        output_config={"effort": "low"},
        messages=[{"role": "user", "content": classification_prompt}],
        stream=False,
    )
```